A cycling-shop owner has an agent that compares competitors' prices. She locked down its network access, yet its web searches still return pages from anywhere. Why?

According to Anthropic's launch-your-agent skill, restricting a Claude Managed Agents agent to specific sites or APIs takes two separate controls, and usually both. Environment networking does not govern the web tools, so she has set only half.

The first control covers the web tools. She sets `allowed_domains` (or `blocked_domains`) on the `web_search` / `web_fetch` entries of the toolset's `configs`, which limits what those tools can reach.

The second covers the sandbox, the environment where the agent executes commands. Setting environment `networking: limited` plus `allowed_hosts` limits what bash, curl and SDKs can reach from there, with `allow_mcp_servers` and `allow_package_managers` as additional settings.

The skill files this pair as hardening to apply after v0, the first launched version.